An analyst moved from the finance team to operations in mid-June, and the finance director wants to see when she last used Claude as part of finance. The Claude API's List User Activity endpoint (Claude Enterprise plan, API key with the `read:analytics` scope) handles this with `filter[]`. On a filtered request, only days matching the filter count toward `last_activity_date`.

```bash
curl -g "https://api.anthropic.com/v1/organizations/analytics/users?starting_date=2026-06-01&ending_date=2026-07-01&filter[]=rbac_group_id:$GROUP_ID" \
    -H 'anthropic-version: 2026-10-21' \
    -H "Authorization: Bearer $ANTHROPIC_API_KEY"
```

With `GROUP_ID` set to the finance RBAC group's id, the date is the last UTC day she was active while a member of that group, consistent with the row's other metrics. Activity on days when she no longer held the group is ignored. The field appears only when last-activity reporting is enabled for the organization.